Automated access certifications, lifecycle management, and centralized visibility for Claude Enterprise are the identity governance capabilities that Saviynt enables through the Claude Compliance API. A team focused on streamlining identity and access management can turn to SailPoint's integration with the same API. What the two have in common is their input: both work by aggregating users, groups, and roles.